Step 2 of the `/chronology` skill, titled "Pull + read", is where the skill gathers the material for a legal timeline. The skill belongs to Anthropic's litigation-legal plugin in the GitHub repository anthropics/claude-for-legal. In this step, PDFs, emails saved as .eml, .docx files and .txt files are read directly. Gmail and Outlook email archives are handled differently. If an MCP connector to the archive is authenticated, the skill queries it by date range plus counterparty or key terms. If not, the user exports the relevant threads to a folder.